**How far timings drift when nothing was changed**

Before trusting a speed difference on a Claude API workload, a developer has to know how much timings move by themselves. The way to learn it is to leave the setup untouched, run it twice over the eval, and take the gap between those two runs. That gap is the noise. If paying for the repeats on every eval task would exceed the budget, part of the tasks can be used instead. This eval slice supports only a statement of which way latency moved, so no figure is quoted from it.